`ANTHROPIC_CUSTOM_HEADERS`, when it comes from managed or project settings, requires approval in certain cases starting with Claude Code 2.1.251. Approval is needed if it sets a credential header, an org/tenant header, a routing header, or an API-behavior header. `Authorization` and `Host` are examples of headers that trigger the requirement.